In a contractor's estimating app, a refused reply leaves a line cut off at "Total labor for the second fl". The app retries on a different model, but the fragment lingers above the new answer. The developer also wants to adjust some request settings on the retry.

Both points are covered by Resumable Messages, a Claude API beta (header `resumption-2026-10-08`). When a refused turn is retried on another model with its resumption token, that model never sees the incomplete block. This holds whether it takes over the turn or starts again, so the app should remove the fragment from its display.

Apart from `resumption`, the retry can also change the fields that a fallback credit retry can change. These are the fields classed as "Can change" and those classed as "Can be removed, not added".